Priya runs IT for a logistics firm whose inference tokens come from an internal secret broker. Her broker team asks how often each laptop will request a new token, and she has started sketching a local token file to cut down the calls.

Claude Desktop on 3P already caches for her. A credential helper is an executable, configured with `inferenceCredentialHelper`, that prints an inference token to stdout. The app keeps that output for `inferenceCredentialHelperTtlSec` seconds. When the key is not set, the cache time is 3600 seconds, which is one hour. Priya can keep the default or choose another value, such as half an hour:

```json
{
  "inferenceCredentialHelper": "/opt/corp/bin/corp-cred-helper",
  "inferenceCredentialHelperTtlSec": 1800
}
```

A value of 120 seconds or less makes Claude Desktop skip its per-turn expiry check.